**Export-only system, data missing. What does Claude for Manufacturing do?**

It points to the export or document that would supply the data. The plugin's shared reply rules cover this case for any system that the plant profile's `### Systems` section lists as `file`, meaning the plant decided at onboarding that the system is file-based. Where data that a connector would have supplied is missing, Claude is told to name the export or document that would fill the gap. The missing data is not a reason to say the system "needs authorising" or to give connector setup steps, which the rules allow only when the person asks how to connect it.